Reading the pixel data of a raw Zoom Video SDK frame means fetching one brightness plane and two colour planes, each as a `char*` pointer. Luminance comes from `GetYBuffer()`, and the two chrominance planes come from `GetUBuffer()` and `GetVBuffer()`. When the size of the whole buffer is needed, `GetBufferLen()` reports it as an `unsigned int`. According to the Windows raw capture example in the partner-built Zoom plugin of anthropics/knowledge-work-plugins, these four methods belong to the `YUVRawDataI420` class.